Service can be interrupted if you revoke Anthropic's access to your bucket. Where Sealed Safety Data is concerned, meaning encrypted prompts, responses, and model reasoning, requests in that workspace may be turned away for as long as access stays removed. Revoking is permitted under customer-owned storage in the Enterprise Frontier Safeguards (EFS) beta. The way to do it, for Amazon S3 or Google Cloud Storage, is the procedure titled "Stop using your bucket", with its steps taken in the sequence given.